When a Zoom token response shows `expires_in` as 3600 and holds only `access_token`, `token_type` (bearer), `expires_in`, `scope` and `api_url` (`https://api.zoom.us`), the app has nothing to refresh with. After the hour is up, it repeats its original request:

```bash
POST https://zoom.us/oauth/token?grant_type=account_credentials&account_id={ACCOUNT_ID}

Headers:
Authorization: Basic {Base64(ClientID:ClientSecret)}
```

That is how the Zoom plugin's zoom-oauth skill, in the anthropics/knowledge-work-plugins repository, describes renewal for Server-to-Server OAuth, Zoom's flow for backend automation.